A cache entry in Claude prompt caching is a hash of the entire prefix that ends at the breakpoint, the block marked with `cache_control`. It does not represent the marked block in isolation. Because the hash is cumulative, it covers everything from the start of the prompt up to and including that block. Altering the breakpoint block, or any block that comes before it, leads to a different hash on the next Messages API request.